An office manager at an architecture firm drafts an offer for a coordinator. She copies the word "exempt" from an older letter, and the firm's lawyer wants to confirm that the label fits this job.

Step 2 of the hiring-review skill, from the employment-legal plugin in Anthropic's claude-for-legal repository, covers exempt versus non-exempt classification. The offer should state the classification and the role should support it. The skill sets three tests:

- Salary basis: is the person paid a fixed salary regardless of hours?
- Salary level: is pay above the applicable federal and state thresholds?
- Duties test: does the role actually involve the exempt duties?

If the offer says exempt but the role description does not support the exempt duties, the skill tells Claude to flag it. Its stated reason is short: "Misclassification is expensive."